**`content` as a single `tool_result` block**

In Model Context Protocol (MCP) sampling, where a server requests LLM output through the client, the `content` field of a user message can be one `tool_result` object. The block names the tool use it answers in `toolUseId` and holds the output in its own `content` array:

```json
{
  "role": "user",
  "content": {
    "type": "tool_result",
    "toolUseId": "call_123",
    "content": [{ "type": "text", "text": "Result data" }]
  }
}
```

Sampling is deprecated as of protocol version 2026-07-28; new implementations SHOULD NOT adopt it, and existing ones SHOULD migrate to LLM provider APIs.